The `mcp-tunnel` Secret is the sensitive data at rest in a programmatic-access install of Anthropic's MCP tunnel Helm chart (research preview on Claude Platform). The chart's setup component creates it, and it contains the tunnel token and the TLS private keys. Its namespace should therefore get the organization's standard protections for Kubernetes Secrets. By contrast, the `api.wif.*` values, such as `api.wif.federationRuleId`, are identifiers rather than secrets, and keeping them in Helm release-history Secrets is not a risk.